**Anthropic Java SDK 2.69.0: roles, workspaces and tools**

In version 2.69.0 (2026-10-07), the Anthropic Java SDK added `display_name` to RBAC (role-based access control) roles and deprecated their `name` field. The operation that lists workspaces gained the `include_default` parameter. The Managed Agents `web_fetch` tool config gained `url_sources`. Typed tool calls for the computer and browser toolsets were added in this release as well.